The Form Completion Assistant use case of the partner-built Zoom plugin (anthropics/knowledge-work-plugins) claims four benefits for co-browsing form assistance, where a support agent guides a customer through a form live. It says form abandonment falls from 35% to 8%, completion time drops from 15 minutes to 8 minutes (47% time saved), submission errors fall by 75%, and customer satisfaction (CSAT) reaches a score of 4.7/5.